The K–5 formative assessment follow-up is described in the English language arts reference of Anthropic's `k12-lesson-differentiation` skill as the highest-stakes such follow-up in ELA. After producing the tiered plan, Claude is to ask specifically for ORF (oral reading fluency) scores, running records or phonics screener results, and is not to treat the question as optional, because the default tiered plan is a best guess. The reference explains that whether a below-level student has a decoding gap or a comprehension gap changes the entire scaffold approach, and that comprehension scaffolds built for a decoding-gap student waste instructional time.